Debate students using a practice app need evidence on motions, and judges expect every claim to trace back to a source. The developer had been asking Claude for arguments and then hunting for links separately.

Claude Platform's web search tool handles both halves: it searches the web and cites the results. In Python:

```python
client = anthropic.Anthropic()

response = client.messages.create(
    model="claude-opus-5-6",
    max_tokens=4096,
    messages=[
        {
            "role": "user",
            "content": "Find recent evidence on four-day school weeks",
        }
    ],
    tools=[{"type": "web_search_20250305", "name": "web_search", "max_uses": 10}],
)
```

The API executes the searches in a server-side loop. On a long-running turn it might stop with `stop_reason` set to `pause_turn`; the app then continues by resending the conversation with `response.content` added as an assistant message, along with the same tools.